An on-call developer checks an automated review job each morning by opening the whole log and reading it from the top. She wants to search for one word and see the result.

The `report()` function in the Claude Cookbook recipe "Build a scheduled repository reviewer", built on the Python Claude Agent SDK, prints lines shaped for a scheduler. First comes a summary line with `session=`, `subtype=`, `turns=`, `denials=`, `cost_usd=` and `tools_attempted=`. The cost shows four decimals, or `n/a` when `total_cost_usd` is `None`, and each tool name appears once. A greppable `VERDICT:` line follows, and then one line per finding. A finding is printed only when its `id`, `file` and `summary` are all strings. In the code, `sequence_of` returns the items of a list-shaped field and `clip` caps the length.

```python
cost = f"{outcome.total_cost_usd:.4f}" if outcome.total_cost_usd is not None else "n/a"
for finding in sequence_of(outcome.payload.get("findings")):
    match finding:
        case {"id": str(finding_id), "file": str(file_path), "summary": str(summary)}:
            print(f" {clip(finding_id)} {clip(file_path)}: {clip(summary)}")
```